`Backend` implementations are the platform-specific classes through which the Anthropic Java SDK supports cloud platforms such as Amazon Bedrock, Google Cloud and Microsoft Foundry. Each platform has a separate dependency, which is installed next to the base `anthropic-java` artifact at an identical version. The backend object goes to `.backend()` on `AnthropicOkHttpClient.builder()`. This example uses Foundry:

```kotlin
implementation("com.anthropic:anthropic-java:3.27.0")
implementation("com.anthropic:anthropic-java-foundry:3.27.0")
```

```java
AnthropicClient client = AnthropicOkHttpClient.builder()
    .backend(FoundryBackend.fromEnv())
    .build();
```